"Who changed the prompt last month?" Nobody on the team behind a museum audio-guide product can answer quickly. Their AI scriptwriter and its runtime settings are assembled in scattered Java builder calls, and they would like the definitions to be files that they can review and track.

For Claude Managed Agents, that is the recommended approach. An agent carries the model, system prompt and tools, and both agents and environments can be defined as version-controlled files. The Anthropic CLI command that syncs those files is:

```
ant apply
```

The Java application then no longer has to create these resources. It keeps the agent ID and uses it when calling `client.beta().sessions().create(...)`. The Java SDK still offers `client.beta().agents().create(...)` and `client.beta().environments().create(...)` in its beta namespace, and those calls are for situations where the team must provision programmatically.